# Briefing: The Tool Calls Behind Steps 3 to 5 of `/analyze-option-vol`

**Subject.** `/analyze-option-vol` is a command in the partner-built LSEG Financial Analytics Plugin, found in the anthropics/financial-services GitHub repository. Its workflow has six steps: it gathers input, generates the volatility surface, discovers option templates, prices the option, computes realized volatility and synthesizes the report. This briefing covers the third, fourth and fifth steps, each of which centers on one LSEG tool.

**Step 3, discovery.** The command calls `option_template_list` for the underlying asset. The purpose is to learn the available option types, expiries and strikes before any option is priced.

**Step 4, pricing.** The tool is `option_value`, and its inputs are the underlying, strike and expiry. The command extracts the premium, the implied vol and four Greeks: delta, gamma, vega and theta. Greeks are the sensitivities of an option's price.

**Step 5, history.** Realized volatility is computed from past prices. The command obtains them by calling `tscc_historical_pricing_summaries` with these settings:

```
interval: "P1D"
tenor: "1Y"
```

From that history it calculates close-to-close realized vol over three windows of 20, 60 and 90 days. Each figure is then compared with the implied vol tenor that matches it.

| Step | Tool | Yields |
|---|---|---|
| 3 | `option_template_list` | Types, expiries, strikes |
| 4 | `option_value` | Premium, delta, gamma, vega, theta, implied vol |
| 5 | `tscc_historical_pricing_summaries` | Prices for realized vol |